# Troubleshooting a self-hosted worker host

The entries below apply to workers that serve self-hosted Claude Managed Agents (beta) environments.

**`mkdir /workspace` fails on a Mac.** macOS mounts its root volume read-only, so the directory cannot be created there. Choose a writable working directory, for example a `workspace` folder in your home directory. If you plan to use memory stores, note that they add requirements and that a macOS host must be prepared for them first.

**Skills and files show up in an unexpected place.** The `ant` CLI worker downloads skills to its working directory, and tools read and write there too. Unless you pass `--workdir`, that location is `.`, meaning wherever the command was launched. Create the directory you want ahead of time, because it must already exist at startup, and then name it:

```bash
mkdir -p "$HOME/workspace"
ant beta:worker poll --workdir "$HOME/workspace"
```

**A TypeScript SDK worker lacks something on a minimal image.** Verify that `unzip` and `tar` can be found on the `PATH` and that Node.js is version 22 or newer. Workers built on the Python or Go SDK do not depend on those binaries, as their standard libraries handle archive extraction.

**`ANTHROPIC_WORK_SECRET` is empty inside your script.** This is expected when `ant beta:worker poll` calls a script through `--on-work`. The variable holds the work item's secret for its session, and the poller never fills it in. You have to set it yourself.